Ahead of the final choice among designed protein binders, all remaining designs need finished re-prediction (A1) and monomer refold (A2) results, and the predictor held back from selection must be among those used. The consensus rule (A4) is applied at this point. Native-context checks (A9), the specificity panel (A6) and binding-dead control mutants (A7) follow, and they are run on the leads. The sequence belongs to the time-short order of work in the binder-gauntlet skill, which is part of the anthropics/life-sciences repository.